Books Sync is a reference file in the payroll-prep skill of Anthropic's small-business plugin, kept in the GitHub repository anthropics/knowledge-work-plugins. It covers posting payroll to the accounting ledger once payroll has run. When the ledger's connector has a journal-write path, meaning it can create journal entries, Claude posts through it. Otherwise Claude hands a balanced entry to the owner or bookkeeper to key in. Which ledgers accept a post through their connector changes by release, so Claude is told to check before promising it and never to name one ledger as the expected home for the entry.